# A procedure for getting from `actor` to a person

A Safety Case from Anthropic lists flagged messages, and the beta Safety Cases API returns each one with an `actor` field for its recorded sender. Follow these steps when the team asks who was behind a prompt.

**Step 1: Check for a sender.** Anthropic records one sender at most. If `actor` is `null`, none was recorded, so go to step 4.

**Step 2: Branch on the platform.** Claude Platform produces `user_actor`, `api_actor`, or `service_account_actor`. Claude Platform on AWS and Claude Models on Google Cloud (Anthropic managed) produce `federated_actor`.

**Step 3: Collect the identifiers.**

- With `api_actor`, a workspace key sent the message. Note `api_key_id`.
- With `service_account_actor`, a service account sent it. Note `service_account_id`.
- With `user_actor`, a personal key or a user's sign-in sent it. Note `user_id` and `email_address`. The address is always `null` if the organization has no parent organization, and it can be `null` elsewhere too.
- With `federated_actor` on AWS, note `provider.signed_principal`. It is the IAM principal's ARN, and AWS signs it. `subject` identifies the caller, but if it is a role session's ARN, its session name might be one the caller selected.
- With `federated_actor` on Google Cloud, note `subject` (the caller's identifier) and `provider.project_number` (the project's number).

**Step 4: Search your own logs.** Look up the message's ID in the logs where your application records message IDs. This step applies even when step 3 yields a `user_id` and an email address, because a `user_actor` names the account and not the prompt's author.